Status 403 Forbidden on the Claude Compliance API reports a scope problem: the key in the `x-api-key` header is valid, but none of its scopes is one the endpoint accepts. These scope errors carry `error.type` set to `permission_error`. Status 401 Unauthorized reports an earlier failure, where a Compliance Access Key (`sk-ant-api01-...`) or Admin API key (`sk-ant-admin01-...`) does not authenticate. An invalid, deactivated or expired key produces that 401 with the type `authentication_error`.